**Q: Porting an agent to `computer_toolset_20260801`. Which request-level settings, outside the `tools` array, might break?**

Look at two things in your Claude Messages API request; both apply equally to `browser_toolset_20260801`.

The first is `tool_choice`. The types `auto`, `any` and `none` work. A `tool_choice` of type `tool` that names the toolset or one of its member tools fails with an `invalid_request_error`, so you can't force a particular member such as `screenshot`.

The second is the `fine-grained-tool-streaming-2025-05-14` beta header, which triggers the same `invalid_request_error` when a toolset is declared. Remove it. Streaming still works without it, but each member's `input` is delivered whole, in a single complete `input_json_delta`, so don't expect partial arguments.